`client.beta.sessions.events.list` is the Python call for reading back the events that seeded a Claude Managed Agents (beta) session. It is needed because the create response does not echo `initial_events`, the events supplied at creation. With `seeded_session` as the created session, this loop prints the seeded message text:

```python
for event in client.beta.sessions.events.list(seeded_session.id):
    if event.type == "user.message":
        for block in event.content:
            if block.type == "text":
                print(f"Seeded event: {block.text}")
```

Most session samples need changes on Amazon Bedrock.